**A pairing session on a Claude Opus 4.1 file-editing script**

Two developers are updating a Python script that lets Claude edit files through the text editor tool. It runs on Claude Opus 4.1 and is moving to Claude Opus 5.6.

**Junior:** The tool list still has `text_editor_20250124`. Can it stay?

**Senior:** No. Claude Opus 5.6 takes exactly one text editor version, `text_editor_20250728`, and the name changes with it:

```python
# Before
tools = [{"type": "text_editor_20250124", "name": "str_replace_editor"}]

# After
tools = [{"type": "text_editor_20250728", "name": "str_replace_based_edit_tool"}]
```

Delete the code that uses the `undo_edit` command too.

**Junior:** We also declare `code_execution_20250522`.

**Senior:** Consider upgrading it to `code_execution_20260521` while we're here.

**Junior:** What about this handler for a 400 error on long sessions?

**Senior:** That reflects Claude Opus 4.1. We never sent the `model-context-window-exceeded-2025-08-26` beta header, so whenever input plus `max_tokens` was larger than the context window, Claude Opus 4.1 returned a 400 error. Claude Opus 5.6 accepts the request as long as the input itself fits.

**Junior:** And if the answer runs out of room?

**Senior:** The response comes back with a stop reason, the field that says why generation ended. A Claude Opus 5.6 response that fills the window stops with `model_context_window_exceeded`, so we need a branch for it:

```python
response = client.messages.create(...)

if response.stop_reason == "model_context_window_exceeded":
    # Handle context window limit appropriately
    pass
```

**Junior:** So a case that used to arrive as an error now arrives in the response.

**Senior:** Yes, and our error handler alone wouldn't see it.